**Tests that stop contaminating each other**

Kwame tests his invoice-parsing skill in Claude Code by running five prompts in a row in one conversation. By the fourth, he can't tell whether the `SKILL.md` instructions or the earlier answers deserve the credit, and his verdicts amount to "looks fine".

The skill-creator plugin for Claude Code handles both problems. For isolation, it spawns one subagent per test case, so each run starts with a clean context. It also records the token count and duration.

For verdicts, it checks each assertion against the output and writes pass or fail, with evidence, to `grading.json`. Kwame can open that file to see which assertions failed and the evidence recorded for them.

To begin, he installs the plugin at the Claude Code prompt in a terminal, then asks Claude to evaluate the skill with skill-creator:

```text
/plugin install skill-creator@claude-plugins-official
```